**`user.custom_tool_result` as an early ending**

`user.custom_tool_result` can close a custom tool call before its work finishes in Claude Managed Agents sessions with async tools (beta). Order matters:

1. Stop the work in your own code.
2. Send the event with `is_error` set to `true` (Java, PHP: `isError`; C#, Go: `IsError`). Its text should say that you stopped the call and whether you know the outcome.

One exception applies. A call that still waits for your confirmation gets a denial, not a result.